**`PermissionRequest` hook input fields**

`PermissionRequest` hooks in Claude Code, which run before a permission prompt, receive `tool_name` and `tool_input` like `PreToolUse` hooks do, but without `tool_use_id`. For an MCP tool, they also receive the `mcp_server` object. Input for a Bash call looks like this:

```json
{
  "session_id": "abc123",
  "transcript_path": "/Users/.../.claude/projects/.../00893aaf-19fa-41d2-8238-13269b9b3ca0.jsonl",
  "cwd": "/Users/...",
  "permission_mode": "default",
  "hook_event_name": "PermissionRequest",
  "tool_name": "Bash",
  "tool_input": {
    "command": "rm -rf node_modules",
    "description": "Remove node_modules directory"
  }
}
```